A complex task benefits from a structured starting point for Claude, yet the details, such as which document to work on, depend on what the user needs at the moment. Combining messages written in advance with parameters filled in on request covers both sides. In MCP (Model Context Protocol), the feature that joins predefined functionality to changing user needs in this way is the prompt, which a server defines and a client retrieves.